No token verification happens inside the Streamable HTTP handler that `createMcpHandler` returns in v2 of the Model Context Protocol (MCP) TypeScript SDK. Once a server is reachable from outside localhost, a token check belongs ahead of the `/mcp` route. For Express apps that check is built from a token `verifier`, a list of required scopes and the server's URL (`serverUrl`) by calling `requireBearerAuth` from `@modelcontextprotocol/express`.

```typescript
const nodeHandler = toNodeHandler(createMcpHandler(createServer));
const requireAuth = requireBearerAuth({ verifier, requiredScopes: ["mcp"], expectedResource: serverUrl });
app.all("/mcp", requireAuth, (req, res) => void nodeHandler(req, res, req.body));
```